**`?sdk_languages=<name>` on the async loop tutorial**

`?sdk_languages=<name>`, added to the URL of the Claude docs tutorial "Build an async tool loop", selects a language other than Python. The names are `typescript`, `csharp`, `go`, `java`, `php`, `ruby` and `rust`. The tutorial's program for async tools on the Messages API comes in five parts that go in one file, in order. It omits the same things as the sample Python loop: progress updates, later user messages, failed requests beyond the SDK's retries, the cases for server tools, the MCP connector and programmatic tool calling, and the `thinking` and `fallbacks` parameters.